**What happens to a custom role's default effort in Claude Enterprise if I later tighten the organization's effort cap? Do I have to go fix the role by hand?**

No manual fix is needed. On Claude Enterprise plans, a custom role's default effort level (the level at which new conversations on the role's default model start) can't be higher than the organization's effort cap for the default model. If you lower that cap below the role's current default effort, the default effort is lowered to match the new cap.

The same rule covers the organization's own default effort level: it can't exceed the organization's cap for the default model, and it drops to match when the cap is lowered beneath it.